**Configure add-in** is the Microsoft 365 admin center page that sets who gets the Claude for Microsoft 365 add-in during a Claude for Government deployment. It offers three choices: **Everyone**, **Specific users/groups**, or **Just me**. Deploying to yourself or to a small group first lets you confirm that the add-in works on a representative device before a wider rollout. In Claude for Government, Claude for Microsoft 365 is in early access.